A game studio uses Claude in two ways: a backend service writes character dialogue through the Messages API, and the programmers run Claude Code on the engine. The tech lead is making a table of which traffic would leave a record if an Anthropic reviewer looked at it.

Access Transparency, which logs such views as `anthropic_access` activities in the Compliance API Activity Feed, covers prompt and response content sent through the Claude Messages API or Claude Code sessions. Two lists narrow that scope. For APIs and features, coverage matches zero data retention (ZDR): those marked ZDR eligible in the feature eligibility table of Anthropic's data retention guide. For products and platforms, only those listed as covered in the Surface eligibility table count. The tech lead checks each row against both lists, then against the stated exclusions, such as consumer plans and partner-operated platforms.